In Claude Code 2.1.335 or later, stdio MCP servers added by a developer, a project, or a plugin can vanish from the `/mcp` list while servers reached at a URL, even a `localhost` one, are left alone. Any hook that relied on a vanished server to check tool calls no longer checks them. That pattern matches an organization that turned off **Allow local MCP servers** on the **Connectors** page of the Enterprise Admin Console. Admins who turn it off should warn developers about the missing servers.